Verisk Underwriting Intelligence is presented in the Claude marketplace under the tagline "Ask questions. Get underwriting insights from Verisk." According to that listing, the plugin enables three activities: exploring information, analyzing risk and supporting underwriting decisions. Users carry out all three through natural-language interactions, meaning that they put their questions to Claude in ordinary words. The plugin is offered for authorized customers.